Intuit Accountant Suite, the Claude connector for accounting and bookkeeping firms, leaves the decision about autonomy with the user. The user chooses which actions Claude can take on its own and which ones need approval. Work that has been completed on QuickBooks client books is recorded in a full audit log. The listing sums this up as "You stay in control."